**Chatty question, sorry! I set a budget on a multiagent Managed Agents session and I'm curious what my webhook endpoint hears when the money runs out. Is it just one event?**

Up to three types are involved, depending on your subscriptions. `session.budget_reached` says that the session hit its budget and paused, and it fires at most once for each budget value. `session.status_idled` also covers a pause at the session budget, though it fires for ordinary waits for input too. `session.thread_idled` fires for a child (subagent) thread that paused because the session reached its cap.

Of the three, only `session.budget_reached` is specific to budgets. To confirm the cause of an idle notification, list the session's events and check `stop_reason` on the latest `session.status_idle` event.